Kofi, a mobile developer, has heard that Claude Code can keep a short plugin list directly in `settings.json`, but he keeps losing track of the nesting. He wants a working example that offers one formatter plugin hosted on GitHub.

What he is after is an inline marketplace under `extraKnownMarketplaces`:

```json
{
  "extraKnownMarketplaces": {
    "team-tools": {
      "source": {
        "source": "settings",
        "name": "team-tools",
        "plugins": [
          {
            "name": "code-formatter",
            "source": {
              "source": "github",
              "repo": "acme-corp/code-formatter"
            }
          }
        ]
      }
    }
  }
}
```

Reading from the outside in, `team-tools` is the marketplace key. Its `source` object has the type `settings`, repeats the key as `name`, and carries a `plugins` array. Each plugin has its own `name` and its own `source` object, here the GitHub repository `acme-corp/code-formatter`. Declaring the plugin doesn't enable it, so Kofi also sets `"code-formatter@team-tools": true` in `enabledPlugins`.